A Ruby application that defines `BaseTool` or `BaseModel` classes with the Claude API Ruby SDK can't place those classes directly in a Message Batch request. A batch request's `params`, which hold its message parameters, take hashes instead. The schema doesn't have to be rewritten by hand, because the class supplies it through `.to_json_schema`.

```ruby
# Report stands for a BaseModel class defined in the application
report_schema = Report.to_json_schema
```